**Building your own Claude plugin**

When no existing Claude plugin fits a team's way of working, a custom bundle of skills, connectors, and sub-agents can be made. Any template built by Anthropic can serve as the starting point and be changed to suit. For guidance through creating one from nothing, Anthropic supplies a plugin dedicated to the job, named Plugin Create.